"How do I get jobs handed to me one at a time, without running them in this process?" asks a Python developer at a subtitle production company. She wants her scheduler to receive each agent job and place it on a free machine.

With a self-hosted Claude Managed Agents environment, where the agent's tools execute on her own hardware, the Python SDK's mid-level work poller does this. `client.beta.environments.work.poller()` takes `environment_id`, `environment_key`, `drain`, `block_ms`, `reclaim_older_than_ms` and `auto_stop`, and it yields `work` items for her code to dispatch.

```python
client = anthropic.AsyncAnthropic(auth_token=environment_key)

async for work in client.beta.environments.work.poller(
    environment_id=environment_id,
    environment_key=environment_key,
    drain=True,
    block_ms=None,
    reclaim_older_than_ms=2000,
    auto_stop=False,
):
    if work.data.type != "session":
        continue
    schedule_container(work)  # her own scheduler function
```

Here `auto_stop=False` leaves the stop call to the launched container. The environment key stays with the scheduler and never enters a container.